**Porting a Claude call from Python to PHP: is it still `max_tokens`?**

*I assumed the parameter names carry over unchanged. Also, what do I tell Composer?*

One name changes: the Anthropic PHP SDK uses camelCase `maxTokens` as the named argument, where Python uses `max_tokens`. The install command pulls in the SDK together with Guzzle:

```bash
composer require "anthropic-ai/sdk" "guzzlehttp/guzzle:^7"
```

```php
<?php

require 'vendor/autoload.php';

use Anthropic\Client;
use Anthropic\Messages\Model;

$client = new Client();
$message = $client->messages->create(
    model: Model::CLAUDE_OPUS_5_6,
    maxTokens: 1024,
    messages: [['role' => 'user', 'content' => 'Hello, Claude']],
);
print_r($message->content);
```

`Anthropic\Client` is the client class, and `Anthropic\Messages\Model` supplies `Model::CLAUDE_OPUS_5_6` for Claude Opus 5.6. The Messages API request goes through `$client->messages->create`, each message is an associative array with `role` and `content`, and the reply sits in `$message->content`.